Authorization server administrators should hear from you when a new version of self-hosted Claude Managed Agents alters workload authorization grants, the beta feature that gets each agent an OAuth access token for protected MCP servers. Suppose your agents reach MCP servers guarded by two different authorization servers: both administrators need the news. To find out what to report, check the incoming release's `CHANGELOG.md` for grant changes, and do that check before you carry out the upgrade.